A podcast producer paid for the music in an episode, yet the episode was removed after someone claimed the track. She asks what she must honestly believe in order to contest the removal. The takedown skill in Anthropic's claude-for-legal ip-legal plugin identifies the statutory test for a DMCA §512(g)(3) counter-notice: a good-faith belief that the material was removed by mistake or misidentification.

The skill's pre-delivery gate gives grounds for such a belief. The use is licensed, the use is fair use, the material is not actually infringing, or the sender doesn't own the work. The producer's paid license points to the first ground. The belief is sworn under penalty of perjury, and in `/ip-legal:takedown --counter` it is confirmed twice, once before drafting and again at the gate. The skill does not decide fair use; an attorney decides whether to proceed.